Counts from `count_tokens`, the Claude API endpoint at `POST /v1/messages/count_tokens`, are model-specific. The number returned holds for the model ID in the request, so that ID should be the one the application will use for inference, meaning the real call that generates a response. In this Anthropic Python SDK example, the count is meant for an application that runs on `claude-opus-5-6`:

```python
from anthropic import Anthropic

client = Anthropic()
resp = client.messages.count_tokens(
    model="claude-opus-5-6",
    messages=[{"role": "user", "content": "Summarize this report."}],
)
print(resp.input_tokens)
```